The week after his company began encrypting its Claude data with its own key, a developer maintaining a recipe-planning app notices that one capability he relied on no longer works. He starts searching his recent commits for a bug.

The cause may not be in his code. Customer-managed encryption keys (CMEK), the setup his company adopted, turn off some features, so a feature that stopped working might be one of them. Anthropic keeps two separate lists of the features that CMEK turns off, one for Claude Platform and one for Claude Enterprise. He should check the list that matches the product his company uses before he debugs further. If the feature is not listed and no other known CMEK cause explains it, the next step is the Anthropic account team.